**One paper too many for the literature review**

A graduate student uploads several papers and chart screenshots to a thesis assistant, then links one more PDF. Claude cannot retrieve it, although the same link worked in an empty chat.

The Claude API returns a 200 response in this case, with the web fetch tool's error inside the body:

```json
{
  "type": "web_fetch_tool_result",
  "tool_use_id": "srvtoolu_02",
  "content": {
    "type": "web_fetch_tool_result_error",
    "error_code": "content_too_large"
  }
}
```

The code `content_too_large` appears when a fetched PDF would push the request past the PDF page or size limits. PDFs and images already in the conversation count toward those limits, which explains the difference between the two chats. The assistant can remove older papers and screenshots from the messages and retry, which can let the fetch succeed. Lowering `max_content_tokens` does not help, because that parameter limits text, not PDFs.